`anthropic_beta_telemetry_destination` is an Anthropic Terraform provider resource that sends request headers, such as an API key, to your observability platform. Importing one preserves those headers. The generated configuration has no `headers_wo` argument, though, because the API never returns header values. To bring the headers under Terraform's management, set `headers_wo` together with a new `headers_wo_version` in a single apply.